**The `BetaClaudeCodeRBACGroupManagedSettings` object**

When a Claude Enterprise organization calls the Get RBAC Group Claude Code Managed Settings endpoint of the Claude API (part of the Claude Code Managed Settings API, in beta), a successful response is one object with six fields:

```json
{
  "created_at": "2019-12-27T18:11:19.117Z",
  "rbac_group_id": "rbac_group_012rppKaSVsmTo6NqRDXQXNF",
  "rbac_group_status": {
    "type": "active"
  },
  "settings": {
    "foo": "bar"
  },
  "type": "claude_code_rbac_group_managed_settings",
  "updated_at": "2019-12-27T18:11:19.117Z"
}
```

The word `type` occurs at two levels. At the top level it never varies: the value is always `claude_code_rbac_group_managed_settings`. The nested one sits inside `rbac_group_status`, a `BetaClaudeCodeRBACGroupStatus`, and says whether the group still counts among the organization's RBAC Groups. It reads `active` when the group does, `deleted` when it does not, and `unknown` when the check cannot be made at the moment.

Both timestamps use RFC 3339 format, but they describe different things. `created_at` belongs to the settings document: it records when the document that the group uses was first stored. That moment may come before the group received its settings, and the value changes when the group is given a different document.

`updated_at` belongs to the group's entry. It marks the latest change either to the group's settings or to the group's position in the order. A group's position shifts any time the count of groups ahead of it changes, so this timestamp can move even though the group's own settings were left alone.

The remaining two fields are `rbac_group_id`, a string, and `settings`, which holds the settings document as a map and can be `null`.